**First week on Managed Agents, writing Python. What's the shortest way to test whether a saved OAuth login for an MCP server still works?**

One SDK call does it. In Claude Managed Agents (beta), a saved login of that kind is an `mcp_oauth` credential inside a vault, the per-user collection of credentials. Pass the credential's ID as the positional argument and the vault's ID as the `vault_id` keyword:

```python
validation = client.beta.vaults.credentials.mcp_oauth_validate(
    credential.id,
    vault_id=vault.id,
)
print(validation.status)  # "valid", "invalid", or "unknown"
```

The result is not a boolean. `validation.status` holds one of three strings, `"valid"`, `"invalid"` or `"unknown"`, so write a branch for each of them. Only `"valid"` confirms that the token works.